### Approved, but the agent never got any output

A Python handler that approves a Claude Managed Agents custom tool call and then moves on has left the call unfinished. The approval is just a verdict; running the tool is still the client's duty, and so is reporting what came out. The follow-up reuses the ID of the `agent.custom_tool_use` event, placed in `custom_tool_use_id` instead of the `tool_use_id` key that the approval used. The missing event is `user.custom_tool_result`.

```python
if approved:
    client.beta.sessions.events.send(session.id, events=[{
        "type": "user.custom_tool_result",
        "custom_tool_use_id": event.id,
        "content": [{"type": "text", "text": call_tool(event.name, event.input)}],  # your function
    }])
```